A head of IT at a regional hospital supplier has a dozen candidate projects and funding for one AI pilot. She wants a way to tell which kinds of work suit a system that decides its own next step.

Anthropic's guide "Building Effective AI Agents" gives a criterion: agents, language model systems that direct their own processes and tool use, are particularly valuable for scaling complex operations where the exact steps can't be predetermined. The reason is that agents adapt to environmental feedback and intermediate results. The guide's examples are incident response, data analysis, customer onboarding flows, and development workflows where automated testing creates feedback loops for iterative problem-solving. She can go down her list asking whether each project's steps can be written out ahead of time, and favor a complex one where they cannot.